`http://localhost:8000/mcp` is the full URL of an MCP Python SDK server that runs locally over Streamable HTTP with default settings. The name `localhost` refers to your own computer, whose address is 127.0.0.1. The number 8000 is the SDK's default port, and `/mcp` is its default path. Only programs on that same computer can reach this URL, so nobody else can use the server there.